A garden design app uses a server tool alongside its own slow rendering jobs. One response is cut short with `stop_reason` set to `max_tokens`, and it contains a server tool call that never got an answer. The app's loop normally appends every response to the history.

With async tools in the Claude Messages API, this response is an exception. A `server_tool_use` or `mcp_tool_use` block has no result when no later block in the response carries its `id` as `tool_use_id`. If such a response stops with anything other than `pause_turn` or `tool_use`, it should be left out of `messages`.

The developer adds that check before appending. One side effect concerns prompt caching: after a response that was left out, a late result (one sent after a call's first result) can invalidate the cache from the previous result on.